**`mcp-tunnels-2026-06-22` versus `mcp-client-2025-11-20`**

`mcp-tunnels-2026-06-22` is the beta of the Tunnels API. `mcp-client-2025-11-20` is a beta of the MCP connector, the Messages API feature for calling remote Model Context Protocol (MCP) servers. Both come up when you work with MCP tunnels on Claude Platform (research preview), and they are separate. A Messages API request to a tunneled server puts an MCP connector beta in its `anthropic-beta` header, which the Python SDK sets this way:

```python
betas=["mcp-client-2025-11-20"]
```